**I maintain a thin in-house HTTP client with no SDK. Which verbs and URLs does it need to cover the whole life of a spending cap in Claude Managed Agents?**

One verb and two URLs. Claude Managed Agents (beta header `anthropic-beta: managed-agents-2026-04-01`) handles every session budget operation with POST:

- **Set:** `POST /v1/sessions` with a `budget` object. Creation is the only moment a cap can be added.
- **Change:** `POST /v1/sessions/$SESSION_ID` with a new `budget` object. The new cap must exceed the list cost the session has already consumed.
- **Remove:** `POST /v1/sessions/$SESSION_ID` with a null budget. Removal is permanent, and the budget can never be re-added.

The two bodies for the session URL look like this, with `amount` in cents ("4000" is $40.00):

```json
{ "budget": { "type": "limit", "max_list_cost": { "amount": "4000", "currency": "USD" } } }
```

```json
{ "budget": null }
```